Cooks following a step-by-step kitchen assistant ask a question, walk off to chop or stir, and come back well after five minutes. The developer already uses prompt caching on the Claude API and is considering a timer that fires dummy requests during the silence. The 1-hour cache duration addresses this case directly, with no quality cost; on earlier models, Anthropic found the cache stayed warm after a pause.

Whether it pays depends on how often pauses happen, because 1-hour cache writes bill at 2x the input price against 1.25x for 5-minute writes. In Anthropic's tests, with 1 turn in 10 coming after a pause, the 5-minute default cost 54% more. With 1 turn in 20, the two durations cost about the same. The developer should count the gaps between requests in real sessions, then choose the duration.